**Isn't `--base-url` at login enough for an `ant` admin profile?**

*I assumed passing `--base-url https://api.anthropic.com` to `ant auth login` resets where my `admin` profile points. A teammate's setup for the Anthropic Admin API has an extra `profile set` line. Redundant?*

It is needed whenever the profile already exists. An `ant` CLI profile holds on to the base URL from its first login, so logging in again with a different `--base-url` does not replace it. Set the value explicitly as part of the admin setup:

```bash
ant auth login --profile admin --scope "org:admin" --base-url https://api.anthropic.com
ant profile set base_url https://api.anthropic.com --profile admin
```

With the second command, the `admin` profile points at `https://api.anthropic.com` regardless of the URL it was first created with.